Teams that want their Claude Managed Agents beta resources under version control can define agents, environments and skills as files and sync them from the command line. The tool for this is the `ant` CLI, the command is `ant apply`, and the companion lock file is `claude-lock.json`. For calling the API directly from a shell, the same CLI is available, with `@file` inlining and the `--transform` option.